**Where per-server OAuth settings go in the MCP Inspector**

Some authorization settings in the MCP Inspector apply to a single MCP server: its client id and client secret, its scopes, whether authorization is enterprise-managed, whether DPoP-bound tokens are requested, and the step-up policy for requests that lack a required scope. Install-level client settings belong in `~/.mcp-inspector/storage/client.json`, but these per-server values live elsewhere, in that server's `oauth` block within the catalog file.